The oncall-setup skill in Anthropic's On-Call Kit is the markdown instruction file that guides Claude through setting the kit up. One of its phases, mining, reads the adopting team's own incident history and discovers that team's failure classes from it. Because the classes come from the team's real past incidents, the CI names that appear in the kit's templates are placeholders. The README is explicit that they are not defaults.